Where the bot stands, what it carries and what surrounds it can all be learned from one request in the Agent Battle Minecraft workshop. Location and world come back as `position`, `dimension` and `time_of_day`; condition as `health` and `food`; belongings as `inventory` and `equipped`, the latter covering hand and armor; surroundings as `nearby_blocks` and `nearby_entities`. Three more fields, `connected`, `busy` and `last_error`, describe the bot's status. The JSON snapshot holding these top-level fields is the response of the bot server's `GET /state` endpoint.